Agent turns lasting minutes can outlive an MCP client's patience, so the client may abandon a blocking tool call before the server's own deadline arrives. The TypeScript MCP server quickstart for Claude Managed Agents (anthropics/claude-quickstarts) gives two ways around this. Claude can poll with `get_session` and `list_events(after_id=...)`. Alternatively it can wait in shorter rounds, calling again after each `status: "timeout"` result, which includes `last_event_id`. The length of a round is enforced by a timer that cuts the stream even when the session is silent, set through the `timeout_sec` argument of `wait_for_idle`.